**Foreign tokens at an MCP server**

Suppose a Model Context Protocol (MCP) server receives a token that is not valid for its own resources. It may neither accept that token nor pass it along, an act the specification calls "transit". The client has a matching prohibition: only tokens that come from the MCP server's own authorization server may be sent to it. Both are absolute requirements (MUST and MUST NOT) found under Token Handling in the 2026-07-28 MCP authorization specification, which applies to HTTP-based transports.